# How to run a deployment immediately with the Claude API (beta)

Run Deployment Now is a beta endpoint of the Claude API that starts an execution of a deployment at the moment you call it. Its method and path are `POST /v1/deployments/{deployment_id}/run`.

**Step 1: Identify the deployment.** The endpoint has a single path parameter, `deployment_id`. It is a string holding the unique identifier of the deployment you want to run. In the shell command below, that value comes from the variable `DEPLOYMENT_ID`.

**Step 2: Set the version and beta headers.** Anthropic's example request sends `anthropic-version: 2026-10-21` together with `anthropic-beta: managed-agents-2026-04-01`.

**Step 3: Send a POST with no body.** The deployment is named in the URL and the request carries no payload. The example states this with `Content-Length: 0`, and it authenticates by passing the API key as a bearer token in the `Authorization` header.

```bash
curl https://api.anthropic.com/v1/deployments/$DEPLOYMENT_ID/run \
    -X POST \
    -H 'Content-Length: 0' \
    -H 'anthropic-version: 2026-10-21' \
    -H 'anthropic-beta: managed-agents-2026-04-01' \
    -H "Authorization: Bearer $ANTHROPIC_API_KEY"
```

**Step 4: Read what comes back.** The call returns a `BetaManagedAgentsDeploymentRun` object, called a deployment run. It describes one execution of the deployment, namely the one you just requested. The record is persistent, and it is append-only.

This command targets `api.anthropic.com`. Claude Platform on AWS and Google Cloud (Anthropic managed) expose the same operation at their own URLs and with their own credentials.